Tribe AI does not begin a new customer account from zero, according to its CTO, Pooja Brown. In Anthropic's case study on the company she said, "We're already starting from 60 because we bring the patterns, tooling and lessons from everything we've already built." Tribe builds AI products and agents on Claude for large enterprises.